**I heard URL client IDs replaced the old MCP registration methods, so my pre-registered client will break. True?**

That is not how SEP-991 was designed. The Model Context Protocol proposal, created 2025-07-07, is fully backward compatible. Pre-registered clients go on working without changes, and so do existing Dynamic Client Registration implementations. Servers can adopt OAuth Client ID Metadata Documents (an HTTPS URL serving as the client ID) incrementally. Clients can check whether a server supports them, which it advertises in its OAuth metadata with `client_id_metadata_document_supported: true`, and fall back to another registration method if it does not. SEP-991 is a historical record of the accepted design, so consult the current MCP specification for later changes.